# Requests that Claude Sonnet 5.5 refuses

Claude Sonnet 5.5 (`claude-sonnet-5-5`) rejects a Messages API request outright when certain settings are unsupported or the input is too large. Three cases come up often enough around extended thinking, the model's reasoning ahead of its final answer, to be worth learning together.

The first concerns the thinking type. Adaptive thinking, written `{"type": "adaptive"}`, lets the model judge how much reasoning a request deserves, and it is the only thinking type that current models such as Claude Sonnet 5.5 take. The legacy manual-budget form, `"type": "enabled"` with a `budget_tokens` count, draws a 400 response whose message names both the offending setting and its successors: `"thinking.type.enabled" is not supported for this model. Use "thinking.type.adaptive" and "output_config.effort" to control thinking behavior.`

The second concerns the parameters `temperature`, `top_p` and `top_k`. Setting any of them to a non-default value gets a request to Claude Sonnet 5.5 rejected in the same manner as the legacy budget form. This happens whether or not thinking is in use.

The third concerns size. The context window caps how many tokens a request can hold, and a prompt that exceeds it fails with a 400 `invalid_request_error`. In a Claude Cookbook demonstration that set `thinking={"type": "adaptive"}` and `max_tokens=20000`, a deliberately huge prompt produced `prompt is too long: 1800065 tokens > 1000000 maximum`. The second figure gives the ceiling: Claude Sonnet 5.5 accepts prompts of at most 1,000,000 tokens. Thinking tokens count towards both `max_tokens` and the context window, and input tokens plus `max_tokens` must fit inside that window.

The message text points to the remedy. Wording about `thinking.type.enabled` calls for a configuration change, while "prompt is too long" calls for less input.